**We treat placeholders as write-once rows in our Compliance API Security posture job. The late event finally turned up, so do we keep both?**

Keep only the real one, and stop treating the row as frozen. This concerns a row 10 placeholder, the stand-in for an attestation that the Security posture endpoint shows but your stored Activity Feed events don't match. Every run that shows the attestation should refresh the placeholder's `status` and `state` from the response. Once an activity arrives whose `created_at` equals the placeholder's `attested_at`, that activity replaces the placeholder. Compare the two values as times, not as strings.